**Budgeting 230 to 260 MB per waiting process**

Roughly 230 to 260 MB of memory goes to every Claude Code process that is held ready and not yet claimed by a session. An application holding two of them should expect about twice that amount. These waiting processes are called spares, and they are created by `prewarm()` in the TypeScript Agent SDK (`@anthropic-ai/claude-agent-sdk`), an alpha function that requires v0.3.282 or later.